Once setup has issued a server certificate from a new certificate authority (CA), a Docker Compose install of a Claude Enterprise MCP tunnel needs its proxy to pick that certificate up. Allow 2 minutes for confirmation, and if none arrives, create the proxy and tunnel client containers again. Each host that you added needs its own copy of the new certificate. Confirmation shows in the proxy's log, which you read repeatedly from the deployment directory:

```bash
docker compose logs --since 1h mcp-proxy
```

The entry that counts is `TLS certificate reloaded`, timestamped later than the setup run.